**Why Claude Science asks again to use your server**

Being asked to allow a server again in Claude Science usually follows a restart or a stretch of disuse. The idle window is three days per chat, one day if the machine has Claude Code 2.1.358 or earlier, and possibly only four hours when multiple chats of yours share the machine. Sleep or a network drop alone is handled differently, since the machine can reconnect by itself days afterward unless you disconnected it. These rules govern connections made with remote control.